Regulatory affairs specialists, clinical trial experts and biostatisticians should be consulted before clinical study planning moves ahead on a generated protocol. That strong recommendation follows a list of four things the document is not: a final study protocol, medical or clinical advice, regulatory approval or authorization, or a guarantee of regulatory success. Both the list and the recommendation are displayed in the Step 5 completion summary of the clinical-trial-protocol skill, in the healthcare plugin of Anthropic's GitHub repository anthropics/healthcare.